A team lead, Hiro, wants everyone on his project to leave vim INSERT mode in Claude Code by typing `jj`. He commits the mapping to the repository's `.claude/settings.json`, and nobody's keyboard behaves any differently.

Claude Code ignores this setting in project files on purpose. `vimInsertModeRemaps`, which maps a two-key INSERT-mode sequence to Escape, is read only from the user settings file, the `--settings` flag, and managed settings. Entries in a project's `.claude/settings.json` or `.claude/settings.local.json` are skipped, so that a checked-out repository can't remap a person's keystrokes.

Each teammate who wants the mapping can add it to their own `~/.claude/settings.json`:

```json
{
  "editorMode": "vim",
  "vimInsertModeRemaps": { "jj": "<Esc>" }
}
```

The other two routes are the `--settings` flag and managed settings.